# Design note: who owns the tool loop and its errors in a Claude agent

Every tool-using agent on the Claude API repeats one cycle: call the API, check `stop_reason`, run the requested tools, append the results and go around again. The design question is whether application code or the SDK owns that cycle.

**What the protocol carries.** Claude asks for a tool with a `tool_use` block, and a `tool_result` block answers it. Success and failure use the same three fields: `"type": "tool_result"`, a `tool_use_id` that repeats the request's `id`, and `content`. A failure puts the error message in `content` and adds `is_error: true`; nothing else distinguishes it. Application code that owns the loop has to catch exceptions and assemble these blocks.

**What the tool runner takes over.** The tool runner is the SDK abstraction that replaces the manual cycle. The developer's work shrinks to three actions: write each tool as a function, give the list of tools to the runner, and read the final message after the loop completes. Wrapping errors, formatting results and tracking the conversation become the SDK's job. A Python tool can therefore contain a line such as the following, with no `except` clause or result dictionary around it:

```python
raise ValueError("Too many attendees (max 10)")
```

**Where to find it.** Every entry point is under beta messages, with names that follow each language's conventions. TypeScript uses `client.beta.messages.toolRunner()`, while Python spells it `client.beta.messages.tool_runner()`. In Java the chain is `client.beta().messages().toolRunner()`, and in PHP it is `$client->beta->messages->toolRunner()`. C# code calls `client.Beta.Messages.ToolRunner()`, and Go code calls `client.Beta.Messages.NewToolRunner()`.